Tier 3 of the seven-tier access ladder in the Claude for Manufacturing plugin is a documented API with a scoped custom MCP wrapper. The ladder calls it "the usual answer for modern cloud ERP and QMS," meaning enterprise resource planning and quality management systems. The wrapper is meant to be thin: it covers only the entities that the plugin's skills actually need and leaves the rest of the API alone.